**Building the model list for a benchmark**

A marine weather service is benchmarking Claude models on turning raw forecasts into advice for sailors. Each run should let the model decide how long to reason, so the developer needs the IDs that allow it.

That feature is adaptive thinking on the Claude API, requested with `thinking={"type": "adaptive"}`: Claude determines per request whether to think and for how long. The supported models, by family, are:

- **Fable:** `claude-fable-5-2`, `claude-fable-5-1`, `claude-fable-5`
- **Mythos:** `claude-mythos-5-2`, `claude-mythos-5-1`, `claude-mythos-5`, `claude-mythos-preview`
- **Opus:** `claude-opus-5-6`, `claude-opus-5-5`, `claude-opus-5`, `claude-opus-4-8`, `claude-opus-4-7`, `claude-opus-4-6`
- **Sonnet:** `claude-sonnet-5-6`, `claude-sonnet-5-5`, `claude-sonnet-5`, `claude-sonnet-4-6`
- **Haiku:** `claude-haiku-5-5`

The harness can loop over these IDs with one request shape, since the setting works on models that think by default and on those that think only when asked.